A hiking directory holds 180,000 trail entries, and its solo developer wants Claude to write a short difficulty note for each. The organization is on the Start usage tier, and the open question is whether everything can be handed over in one sitting.

With the Claude Message Batches API, it can, as two batches. The Start tier's batch limits are:

- 1,000 requests per minute (RPM)
- 200,000 batch requests in the processing queue
- 100,000 batch requests per batch

Each trail is one batch request, meaning one part of a Message Batch. A single batch can't hold 180,000, so the developer splits the work into batches of 100,000 and 80,000. Together they stay below the queue cap of 200,000, provided that other batch work, on any model, adds no more than 20,000 queued requests. These figures are maximums, not guaranteed minimums.